**Q: Our controller is out next week. If Claude's Finance plugin handles the close, can we file what it produces without anyone looking it over?**

No. The listing for the Finance plugin warns that all outputs should be reviewed by qualified financial professionals before use in reporting or filings. The plugin assists with the full close cycle, from booking accruals to generating the P&L (profit and loss statement). It supports month-end close, journal entry preparation, account reconciliation, financial statement generation, variance analysis and SOX (Sarbanes-Oxley) audit workflows. Your team can use it for those steps while the controller is away, but a qualified financial professional should still review the results before they go into a report or a filing.